**How the requests-per-minute limit counts a fast-to-standard attempt**

The requests-per-minute limit applies per model, and Claude API server-side fallback can draw on it twice for one attempt. Server-side fallback retries a refused request on another model. When an attempt is refused at fast speed (fast mode) and then runs at standard speed, that model's limit is charged two requests. Capacity estimates for a fallback model used with `speed: "fast"` requests should count such attempts as two each.